The California Attorney General and the California Privacy Protection Agency (CPPA) both appear in the Regulatory Source Catalog of reg-feed-watcher, a skill in Anthropic's claude-for-legal regulatory-legal plugin, with URLs verified as of May 2026. The Attorney General has an RSS feed at `https://oag.ca.gov/news/feed/729/oag.ca.gov` that needs no authentication and carries press releases, CCPA (California Consumer Privacy Act) enforcement and multistate actions. The CPPA page, `https://cppa.ca.gov/announcements/`, covers CCPA regulations, enforcement and advisories. No direct RSS URL was located for it, so its email list is the primary channel, with page monitoring or manual entry also suggested.